An agent that opens several lines of research nobody requested, or collects far more context than expected, may be reacting to tool instructions written for a previous Claude model. Tools that undertriggered before are likely to trigger appropriately now, so telling the model to use a tool whenever in doubt makes it overtrigger. The remedy is to delete such lines and to tie tool use to a condition, such as improving understanding of the problem, in place of a blanket default. A lower `effort` setting is the fallback. This pattern belongs to Claude Opus 4.6, whose extra upfront exploration grows at higher `effort` and often helps results.